**Q: We maintain an MCP SDK, and some peers still speak the old experimental tasks while others use the extension. How do we support both?**

Shim it in the SDK. SEP-2663 (the Model Context Protocol Tasks Extension, created 2026-04-27) describes implementing the experimental `2025-11-25` flow and the extension flow in parallel, then dispatching on two inputs: the negotiated protocol version and the client capability the peer declared.

Both inputs matter. Version `2025-11-25` with the legacy `tasks.*` capability gets the experimental flow. Version `2026-06-30` with `io.modelcontextprotocol/tasks` gets the extension's full lifecycle. A capability paired with the other version does not enable the extension. Two parallel implementations are needed because the experimental feature and the extension are not wire-compatible.